**`422 Unprocessable Entity` in the Snowflake SQL API v2**

`422` does not mean "bad request" in this API. Snowflake returns it for SQL-level failures, such as a syntax error, an object that is not found, or permission denied on a table. The HTTP request itself was well-formed, but the statement failed. The snowflake-api skill reference in Anthropic's claude-tag-plugins repository says to read the response's `message` and `sqlState` fields and not to retry blindly.